**Q: The normal `/code-review` in Claude Code is fine, but is there a heavier review I can step up to before a big merge?**

Yes. Add the `ultra` argument:

```text
/code-review ultra
```

That escalates from the local review, which runs in your own session, to ultrareview, a deeper review that runs in the cloud.

You have to be authenticated with a claude.ai account, and that is one of several requirements. Organizations that have Zero Data Retention enabled, have the HIPAA configuration applied to Claude Code and Cowork, or use customer-managed encryption keys (CMEK) can't run it. It also isn't offered on Amazon Bedrock, Google Cloud's Agent Platform, or Microsoft Foundry, where the same command produces a local review in your session instead.